Eight strings make up the full set of stop reasons in the Claude Messages API, and code that branches on them has eight cases. Two end in "turn": `"end_turn"` and `"pause_turn"`. The other six are `"max_tokens"`, `"stop_sequence"`, `"tool_use"`, `"refusal"`, `"model_context_window_exceeded"` and `"schema_enforcement_failed"`. The type that enumerates them is called `StopReason`.